The Android Video SDK skill is one of the platform skills in the Zoom plugin, a partner-built Claude plugin kept in Anthropic's knowledge-work-plugins repository on GitHub. Its subject is building a fully custom user interface for video sessions in an Android app. That interface belongs to the app itself and is not the Zoom Meeting UI. The wider plugin helps with planning, building and debugging Zoom integrations, and this skill is the part that deals with Zoom's Video SDK on Android.